**With `--load-workers 4` in the MCP Inspector CLI, does each process run the full rate I set? And will I get four OAuth prompts?**

No on both counts. `--load-concurrency`, `--load-requests` and `--load-rate` are divided evenly among the workers, so `--load-rate 4000` over 4 workers means each one handles a quarter. Settings outside those three, including the duration, warm-up, scenario and argument rows, are passed to every worker unchanged. A 60-second duration is 60 seconds for each of them.

For sign-in, the CLI first makes a single connection, so any authentication is finished before a worker launches. It then re-runs its own command as `n` child processes, and those children connect using stored credentials only.